After trying a colleague's firmware-build routine in Claude Code, an engineer at an e-bike maker finds that an unrelated project no longer builds. The routine's setup script had installed a tool for the whole machine and replaced the version that the other project relied on.

The routine is an Agent Skill: instructions and scripts in a folder that Claude uses automatically when relevant. In Claude Code, global package installation by a Skill is discouraged. A Skill should install packages only locally, to avoid interfering with the user's computer.

The author changes the script so that dependencies land inside the project, and adds the rule to the instructions in `SKILL.md`:

```markdown
## Instructions
Install any needed packages locally for this project. Do not install them globally.
```

The Claude API has a stricter rule: Skills there cannot install packages during execution at all.